On each entry of `chat_messages`, `created_at` records a moment that depends on the message's `role`. For a `user` message it is the time of sending. For an `assistant` message it is the time at which Claude finished generating the message. This applies to responses from Get chat messages (`GET /v1/compliance/apps/chats/{chat_id}/messages`), the Claude Compliance API endpoint that returns the content of a claude.ai chat to Claude Enterprise organizations.